**Q: I'm new to administering Claude Desktop on 3P. Can I pick the effort level our main model starts at, or are we stuck with whatever Anthropic chose?**

You can pick it. In Claude Desktop on 3P (third-party), the managed-configuration key `defaultModelEffort` ("Default model effort", an enum, since version 2.110.0) sets the level the default model starts at in place of Anthropic's recommended level. It accepts `low`, `medium`, `high`, `xhigh`, or `max`.

```json
{"defaultModelEffort": "medium"}
```

The default model is the first entry in `inferenceModels`, the key that lists models for the picker. Without that key, it is the first model in the picker. A user's own effort choice for that model still applies unless `alwaysStartWithDefaultModel` is on.